**Q: I'd like the Claude Code sandbox to stop isolating the filesystem, but I still want it to control outbound network traffic. Do I have to give up both?**

No. Claude Code, Anthropic's agentic coding tool, added a setting for this case in version 2.1.216. It is called `sandbox.filesystem.disabled`, and it skips filesystem isolation while keeping network egress control, meaning control over outgoing network connections. The setting affects the filesystem half of the sandbox, and the network half stays in force. Because the setting was added in 2.1.216, check that your installed version is at least that one before relying on it.